**A database behind Claude's memory, in four languages**

A team that keeps Claude's memory files in a database, cloud storage, encrypted files or plain files on disk can leave the tool interface and the request-and-result loop to an SDK helper. Which one depends on the language:

- Java: implement `BetaMemoryToolHandler`
- TypeScript: use `betaMemoryTool`
- C# or Python: subclass `BetaAbstractMemoryTool`

Only those four SDKs provide a helper for the Claude API memory tool (`memory_20250818`). The helpers belong to the SDKs' beta namespace, although the tool itself needs no beta header.